`surfaces` is a field of an object entry in `disabledBuiltinTools`, the list of removed built-in tools in Claude Desktop on third-party (3P). It names the part of the app that loses a web tool: `"claude"` means the Claude tab, and `"code"` means Code sessions. Objects need Claude Desktop 19.9903.0 or later. This list takes Web Search out of the Claude tab and leaves it in Code:

```json
[{ "tool": "WebSearch", "surfaces": ["claude"] }, "mcp__none__none"]
```

The plain name `mcp__none__none` matches no tool and is there for earlier versions, which turn off every built-in tool when all entries are objects.